**Design note: what each check on a knowledge graph can show**

A graph built with the Python notebook in the Claude Cookbook knowledge graph guide can be examined in three ways, each with its own reach.

**Reading a grounded answer.** When `claude-sonnet-5-5` was given serialized graph edges and asked which locations connect to Apollo 11 people, it reported the Moon as the only directly linked location. It labeled the route to Kennedy Space Center as indirect, running through the Apollo program, and it said plainly where the graph lacked an explicit edge. With no graph, the same model produced a long list of birthplaces, schools and mission sites from pretraining. The grounded reply therefore reflects what the graph contains, since its claims cite extracted edges.

**Entity precision and recall.** Graph quality is measured against a gold set of hand-labeled answers. The one shipped in `data/sample_triples.json` is small and covers two of the articles. A companion file, `data/alias_map.json`, maps surface-form variants to gold names, which keeps "the Moon" from being scored differently than "Moon". The notebook's evaluation cell uses both files, and it scores entities only.

**Relation scores.** For edges, a standalone script is needed. It runs from the repo root and scores relations in addition to entities:

```
uv run python capabilities/knowledge_graph/evaluation/eval_extraction.py
```

A relation counts as matched when its (source, target) pair agrees with gold, and predicate wording is ignored. Under that rule `(Neil Armstrong) --[commanded]--> (Apollo 11)` would match any gold relation with the same source and target, whatever its predicate says. The relation recall that the script reports is for this reason an upper bound.